At a large media company with several hundred active Slack channels, an IT administrator splits Claude costs by channel. The rows add up to less than the day's overall figure, and she suspects a bug.

This is a cap in the Claude API's legacy `GET /v1/organizations/analytics/cost_report` endpoint (Claude Enterprise plan, `read:analytics` scope). With `group_by[]`, each time bucket reports at most its top 100 groups and has no remainder row, so results aren't exhaustive when a dimension has more than 100 distinct values. Omitting `group_by[]`, the default, gives one total per bucket.

The accepted dimensions are `claude_tag_category`, `claude_tag_user_id`, `context_window`, `cost_type`, `inference_geo`, `model`, `product`, `rbac_group_id`, `slack_channel_id`, `speed` and `token_type`.

```
GET /v1/organizations/analytics/cost_report?starting_at=2026-03-01T00:00:00Z&group_by[]=slack_channel_id
```

For new integrations, `GET /v1/organizations/analytics/cost` replaces this report.